**Q: I assumed `events/poll` in the MCP Inspector CLI would keep running and print events as they arrive. It exited immediately, and it missed a deploy from five minutes ago. Is that a bug?**

Both behaviors are by design. `events/poll` sends a single request and exits; it isn't a poll loop. Your script drives the loop: read `cursor` from each result and pass it back as `--cursor` on the next run.

```bash
mcp-inspector --cli https://example.com/mcp --protocol-era modern \
  --method events/poll --event-name deploy.completed --cursor "$CURSOR"
```

The missed deploy comes from leaving `--cursor` off. Without a cursor the poll starts from now, so it returns nothing that happened before it. Keep `--protocol-era modern` on each run (or use a catalog entry with `protocolEra: "modern"`), because the Events extension requires the 2026-07-28 protocol or later.